Some concerts in a ticket reseller's database have no opening act, and the developer marked that field with the `nullable` keyword. Requests using the schema began returning a 400 error after the switch to Claude Opus 5.6.

With structured outputs (replies shaped by a JSON schema) or strict tool use (tools marked `strict: true`), Claude Opus 5.6 rejects most keywords that aren't part of JSON Schema. They need to be removed. For `nullable`, the replacement is an `anyOf` that lists the field's original schema alongside `{"type": "null"}`:

```json
{
  "opening_act": {
    "anyOf": [{ "type": "string" }, { "type": "null" }]
  }
}
```

The reseller should scan its remaining schemas for other nonstandard keywords. When the schema belongs to a tool, changing it counts as an edit under Claude Opus 5.6's append-only conversation check, so make the change in new conversations if possible.